**Two receipts from Anthropic this month. Were we double-charged for our Claude Team plan?**

Check whether your organization has enabled usage credits, because that explains a second receipt. On a Claude Team plan purchased directly on the web, every usage credit purchase is charged separately from the subscription and gets its own receipt. In that case one receipt is for your seats and the other is for the usage credits that were added.

Nobody has to have clicked anything for this to happen. Purchases made automatically by auto-reload produce receipts just as credits added by an owner do, and any usage bundles that an owner buys are charged and receipted separately from the subscription too.